# Scoping a backup: what a database dump of self-hosted Claude Managed Agents contains

A backup plan starts with knowing what the database holds. In self-hosted Claude Managed Agents, you run both the server and its database, and several kinds of data live partly or wholly somewhere else.

**First confirm that a database exists.** The default is to have none. In that case the server holds agents, sessions, and session history in memory, so there is nothing to dump, and a restart erases all of it. Once you set up a database, the server stores that data there.

**Files are only half covered.** When the Files API is turned on, a dump includes each file's name, size, and owner. The contents are in your file store, which is a bucket or a directory. A plan that copies the database alone captures the descriptions of the files without their contents.

**Vault credential secrets can be in two places.** Without a secret manager, the server keeps these secrets in the database. After you configure a secret manager, the secret of each new vault credential goes there instead. Secrets that the server stored earlier stay in the database, so a dump can still contain them.

**Telemetry is never in the dump.** The server keeps no log files and stores no traces or metrics. It doesn't even record traces or metrics until you turn them on with the standard OpenTelemetry environment variables, and it sends them only where those variables point. A Prometheus endpoint can also expose metrics. How long the log, traces, and metrics last is decided by your log pipeline, your collector, and your tracing backend.